On platforms such as the Claude API, a company can find out for itself whether zero data retention (ZDR) access is on: it reviews each workspace's retention setting and sends a test request, and only then moves traffic for its eligible customers. That self-check isn't the route on three platforms. With Microsoft Foundry, Amazon Bedrock, or Claude Models on Google Cloud (Google managed), the party that confirms access is the company's Anthropic account team.